**Allowing package managers and MCP servers while networking stays limited**

An agent's job might involve installing packages and using MCP servers, with network access otherwise kept limited. Claude Managed Agents expresses that combination on the cloud environment. One key picks the limited type, and two boolean keys each permit one kind of access:

```ruby
networking: {
  type: "limited",
  allow_package_managers: true,
  allow_mcp_servers: true
}
```

In the Ruby SDK, this hash is placed under the `networking` key of `config`, next to `type: "cloud"`, in the call to `client.beta.environments.create`.